To keep the day's decisions for use in another assistant, a user can tell Claude, "Save what we decided today so I can pick it up in ChatGPT." To check colleagues' reactions, the question is "What did my team say about the launch note?" For sharing a plan, the request is "Send this plan to my team on Jetpost." Each of these is an example prompt from the Claude marketplace listing for the Jetpost plugin.